# Claude Code security and privacy: questions and answers

**Where are Anthropic's security reports and certificates?**
They are at the Anthropic Trust Center, trust.anthropic.com, which offers resources such as the SOC 2 Type 2 report and the ISO 27001 certificate. Claude Code is developed according to Anthropic's security program.

**Which privacy safeguards protect my data?**
Sensitive information has limited retention periods, access to user session data is restricted, and users control their data training preferences. Consumer users can change their privacy settings at any time at claude.ai/settings/privacy.

**Which terms apply to my account?**
Team, Enterprise and API users fall under the Commercial Terms of Service. Free, Pro, Max and Ultra users fall under the Consumer Terms. The Privacy Policy gives further details.

**How does Claude Code store my API key or token?**
The answer depends on the platform. The macOS Keychain holds them when it is available. Linux uses a file with mode `0600`, and Windows uses a file that inherits your user profile directory's access controls.

**Is Claude Code immune to prompt injection?**
No system is completely immune to all attacks. Prompt injection is the insertion of malicious text by an attacker who wants to override or manipulate an AI assistant's instructions. Claude Code's safeguards reduce that risk significantly. One example is that Manual mode, the permission mode that starts read-only, requires explicit approval for sensitive operations. Good security practices are still needed when you work with Claude Code or any other AI tool.